**Catching an invented source**

A recommended organization may sound entirely believable and still not exist. You can look for this failure in Claude or any AI assistant by requesting two or three named resources in your field: a regulator, a well-known supplier, a trade association or an industry publication. Take one or more of the suggestions and verify three things yourself, namely whether the organization is real, whether its website is correct, and whether its contact details hold up. Because the confident invention of a source is a hallucination, the procedure is known as a hallucination test.